**I turned on thinking and kept `max_tokens` where it was. A colleague says the reasoning now competes with the answer for that number. True?**

Your colleague is right. On the Claude API, thinking tokens (the tokens Claude generates as it reasons) are a subset of your `max_tokens` parameter, so they come out of that value and are not added on top of it. They show up in three other places as well. They count toward the context window limit, along with all other input and output tokens. They are billed as output tokens. They also count toward your rate limits. When you enable thinking, revisit your `max_tokens` value, cost estimates, and rate limit planning with those tokens included.